**Q: My HTTP wrapper automatically retries on server errors. Now we have two identical Claude Tag Bundles. What happened?**

The retry created the second one. In the Claude Tag API (beta, Claude Enterprise organizations only), each request to create a Bundle, the resource whose ID starts with `capp_`, makes a new Bundle, even when it repeats an earlier request. An `Idempotency-Key` can't prevent this, because no endpoint takes one.

Exclude Bundle creation from the wrapper's automatic retries. When a create request times out or returns a `5xx` error, wait briefly, list your Bundles, and check whether the one you wanted is already there. Resend the request only after that check. Creating a Bundle is the one change in this API that isn't safe to repeat.